For competition math problems of the kind set at the IMO, the Putnam or the USAMO, the Claude marketplace on claude.com lists a plugin built for that purpose. It is called Math Olympiad, and its page is at https://claude.com/marketplace/plugins/math-olympiad. Those three contests are the ones its listing names when describing the problems the plugin is designed to solve.